**I'm writing a parser for the Claude Tag call that lists a Bundle's Slack attachments. What does the top level of the JSON contain?**

Two fields. The beta List Bundle Targets endpoint of the Claude API, `GET /v1/organizations/claude_tag/bundles/{bundle_id}/targets`, returns:

- `data`: an array of `BetaClaudeTagBundleTarget` objects. These are the Bundle Targets on the current page, ordered newest first. A Bundle Target represents an organization-owned Slack channel or Slack workspace that the Bundle is attached to.
- `next_page`: either a string or null. The string is a cursor for the following page, and null means you have reached the last page.

Type `next_page` as nullable in your parser, and remember that `data` holds a single page, not necessarily the Bundle's full set of targets.